28,000 levels is the deepest nesting that Claude Code accepts in a value returned by a plugin hook or a workflow script; anything deeper is rejected with an error that states the limit. The cap dates from version 2.1.299, released October 14, 2026. A workflow script written against the earlier allowance of 100,000 levels could therefore see its returned value refused after the update.